# How to start working with Claude Tag in Slack

Claude Tag is one of the starting points in the Claude Academy collection "Building effective human-agent teams", which explains how people and AI agents operate as a single team, shares insights from companies already working that way, and also shows how to build an agent of your own. These steps follow the Claude Tag path, using three of the collection's resources.

1. **Check the channel.** Before anything else, make sure Claude Tag has been added to the Slack channel you plan to use.
2. **Pick something to hand over.** If no task comes to mind, open "Tasks to try with Claude Tag in your workspace". This catalog lists tasks to give Claude Tag once it is in your workspace. Every entry shows the prompt that starts the task and what comes back.
3. **Send the first message.** With Claude Tag in the channel, your first message to it hands over your first task. "Hand Claude Tag your first task" covers this step along with the channel check.
4. **Plan for the wider organization.** "Best practices for using Claude Tag" deals with working with Claude Tag across an org. Its three topics are setting Claude Tag up where it has context, writing a task that goes well, and progressing from one-off requests to work that Claude Tag runs on its own.

The first message in step 3 is a one-off request. The last of the three best-practice topics picks up from there.